Late on a Thursday, a platform engineer named Owen reads a Slack thread where Claude reported a possible injection flaw in its own change, and then notices that the change was pushed anyway. He had expected the warning to stop the push.

This is how the **Security Guidance** plugin in Claude Tag works. Anthropic's plugin has Claude review the code it writes, at commit, at push, and at the end of a reply. It flags problems and suggests fixes, and Claude addresses the findings or reports them in the thread. It doesn't block a commit or a push.

What Owen wants is a gate, and that belongs in the repository. To require review before code merges, he uses the repository's branch protection and required checks. The plugin can stay on to surface problems, while those repository settings enforce the review.